**Making a prompt generator wait until the user types or leaves (TypeScript Agent SDK)**

When no chat message is queued, the async generator passed as the `prompt` of `query()` in the TypeScript Claude Agent SDK should pause until a message arrives or the chat closes. Saving a promise's resolver in a variable called `wake` does this, and the generator resets `wake` to `null` after resuming. Text is checked before the `closed` flag, so queued messages are yielded before the generator returns. The functions are `pushMessage()`, `closeInput()` and `userMessages()`:

```typescript
import type { SDKUserMessage } from "@anthropic-ai/claude-agent-sdk";

const pending: string[] = [];
let wake: (() => void) | null = null;
let closed = false;

async function* userMessages(): AsyncGenerator<SDKUserMessage> {
  while (true) {
    const text = pending.shift();
    if (text !== undefined) {
      yield { type: "user", message: { role: "user", content: text }, parent_tool_use_id: null };
    } else if (closed) {
      return;
    } else {
      await new Promise<void>((resolve) => (wake = resolve));
      wake = null;
    }
  }
}

function pushMessage(text: string): void {
  pending.push(text);
  wake?.();
}

function closeInput(): void {
  closed = true;
  wake?.();
}
```